The **Claude's access** table in Claude Tag lists the access that reaches a Slack channel. An admin finds it by opening the channel from the **Channels** tab under **Claude's access** at `claude.ai/admin-settings/claude-tag`. Items that a bundle brings appear under that bundle's row. The **Inheritance** column shows, for each bundle and each item outside a bundle, whether it was added on the channel's page or inherited from the workspace or from **Slack**.